Sending only the new plugin's ID to a Claude Tag Bundle that already holds three plugins for Claude's Slack sessions would remove those three. An empty list would remove everything, and a stale list would drop a plugin added in claude.ai since the read. The safe request is the full, freshly read list with an ID added or left out, and it may include entries that don't load. The cause is the whole-list replacement performed by the Bundle plugins update in the Claude Tag API (beta, Claude Enterprise only).